A very large agent session on a self-hosted Claude Managed Agents server gets skipped when sessions are checked for risky behavior. Among the sessions that are reviewed, errors run in both directions: Claude Haiku 5.5 might flag one by mistake or overlook something risky in another. Keep these limits in mind when reading what risk detection reports.